The `oidc_discovery_url` of an Idira Secure Workload Access (SWA) trust domain serves its OpenID Connect discovery document. Requesting it from outside your network, with no credentials, confirms that Anthropic can fetch the public keys for Claude API federation.

```bash
curl -sS "https://acme.secretsmgr.cyberark.cloud/api/swa/trust-domains/prod.example.com/.well-known/openid-configuration"
```

Verify that `issuer` in the response matches your issuer URL exactly. Next, request the `jwks_uri` URL and make sure `keys` isn't empty.